**Before assuming a model and endpoint pair has provisioned capacity**

Two inputs are needed to answer a throughput question about Claude on Google Cloud's Agent Platform: the model and the endpoint type. Start at Google Cloud's "Anthropic's Claude on Google Cloud models" page, follow it to the model's own page, and see which endpoint types offer provisioned throughput there. No lookup is needed for pay-as-you-go traffic, since the global, multi-region and regional endpoints of Claude Models on Google Cloud (Google managed) all accept it.